**What gets deleted between draining and revoking access?**

Retiring an Amazon S3 bucket from Enterprise Frontier Safeguards (EFS, a beta feature) involves one Admin API delete, and its target isn't the bucket. By that point you have detached the bucket from every workspace and kept it while it drained. Anthropic's access is still in place, because removing access is the fourth and final step. The object you delete in between is Anthropic's own record of the bucket, which the Claude Admin API calls the External Storage.